Sending a message to Claude, or running everyday `ant` CLI commands, isn't possible from a profile that was set up for organization webhooks in a Claude Console organization. The cause is the profile's scope list, which contains `org:admin` alone after a login with `--scope "org:admin"`. For regular work, go back to your earlier profile; if that was `default`, this command activates it:

```bash
ant profile activate default
```